Requests that route to Anthropic infrastructure and are covered by AES-256 disk encryption there, even though Claude Code is being used through Microsoft Foundry, come from a deployment whose hosting option is Hosted on Anthropic. The other option is Hosted on Azure. Which of the two a deployment uses determines how Claude Code data is encrypted at rest on Microsoft Foundry.